Viktor manages IT for a litigation boutique. The firm keeps documents in iManage, runs matters through Everlaw and chats in Slack, and the partners ask whether an AI tool can reach those systems.

Claude for Legal, the anthropics/claude-for-legal repository, includes MCP connectors, the data connectors that link its plugins to outside systems. The README sorts them into two groups. General productivity covers Slack, Google Drive and Box. Legal-specific systems include Ironclad, DocuSign, iManage, Everlaw, CourtListener "and more," so the five named there are not the complete list. All three of Viktor's systems appear: Slack in the first group, and iManage and Everlaw in the second. The README counts connectors among the things a team tunes to how it works, along with the underlying skill and the practice profile.